The robotics club at a high school meets in an hour, and its coach, Mr. Okafor, cannot get Claude to act on a gearbox model in Autodesk Fusion. He needs to know what to check.

The Fusion MCP server, which connects Claude to a live Autodesk Fusion session, has three requirements:

- Fusion must be installed and running locally.
- The MCP server must be enabled in Fusion, under Preferences > General > API > Fusion MCP Server.
- Claude Desktop must be installed and configured with the correct port.

Mr. Okafor goes through them in order. Having Fusion installed is only half of the first requirement, since it must also be running; the server sends commands to an active session. He then opens Fusion's preferences to confirm the server is enabled, and finally checks the port configured in Claude Desktop.